**Q: Adspirer Marketing Analytics: which host does its connector reach?**

It connects to `mcp.adspirer.com`. The Adspirer Marketing Analytics plugin in the Claude marketplace includes a connector named Adspirer Analytics, and that address is the one listed for it. The plugin, made by Adspirer, delivers its read-only marketing and advertising analytics through Adspirer's hosted Analytics MCP server. Alongside the Adspirer Analytics connector, the plugin comes with six skills, five slash commands and one agent, `adspirer-analytics-agent`.